**Quick one: after a policy block, what's the "start over" action in each Claude app?**

For a denial from Inference hooks (the Claude Enterprise feature in which your organization's AI security server allows or denies requests before the model runs), the recovery steps differ by app. Three apps have a clean-slate option:

- **claude.ai:** open a new chat.
- **Claude Code:** run `/clear`.
- **Cowork:** select **New task**.

In Cowork, **New task** is the right choice when the denied content sits in a file or in an earlier message. Starting fresh helps because every request carries the full conversation, so a server that evaluates the whole transcript keeps denying requests until the denied content is gone. Don't bring the same content or file into the new session.